The `slack-messaging` skill in the partner-built Slack plugin (anthropics/knowledge-work-plugins) recommends emoji reactions in place of reply messages for simple acknowledgments. It attaches a caveat: the Slack MCP tools, which the plugin provides for working with a Slack workspace, can't add reactions. The skill therefore tells Claude to suggest that the user add the reaction manually, if that is appropriate.